**Q: Our self-hosted runners sit directly on Linux VMs. No Kubernetes, no SSH server. What goes in the egress script's node, Kubernetes, and SSH values?**

Set all three to `none`:

```bash
NODE=none
KUBE_API=none
LOCAL_SSH=none
```

In `egress-check.sh`, which tests the runner egress rule for Claude Code's self-hosted Agent Proxy (public beta), each value has its own condition. `NODE` is `none` for a runner directly on a VM. `KUBE_API` is `none` anywhere outside Kubernetes. `LOCAL_SSH` is `none` in a pod or container, or on a VM without an SSH server.

A VM runner that does have an SSH server gives `LOCAL_SSH` an address and port, which is `127.0.0.1 22` in the template.